**New to Claude Code plugins. Could someone show me what a saved plugin option actually looks like in settings.json? Mine is a plugin called deployer from our acme-tools marketplace, with an API endpoint option.**

Saved non-sensitive options live under the `pluginConfigs` key. For the `deployer` plugin from the `acme-tools` marketplace, an option named `api_endpoint` is stored like this:

```json
{
  "pluginConfigs": {
    "deployer@acme-tools": {
      "options": {
        "api_endpoint": "https://api.example.com"
      }
    }
  }
}
```

The key `deployer@acme-tools` is the plugin ID: the plugin's name, an `@`, then the marketplace's name. Claude Code writes this entry to your user settings when you fill in the plugin's configuration dialog. An entry like this counts only in user or managed settings; Claude Code ignores it in project and local files.